Anthropic's automated trust and safety systems can flag a chat or session on the Claude API, and a flag changes how long data may be kept: inputs and outputs may be retained for up to 2 years. Having a zero data retention (ZDR) or HIPAA readiness arrangement in place does not remove this possibility. Anthropic may likewise retain data under either arrangement where the law requires it.